The number 9 in a Zoom RTMS handshake stands for two media types at once. AUDIO has the flag value 1 and TRANSCRIPT has the flag value 8, and combining the two flags yields 9. The low-level RTMS connection example in the Zoom plugin, part of Anthropic's knowledge-work-plugins repository, sends that combined value in the `media_type` field:

```javascript
media_type: 9  // AUDIO(1) | TRANSCRIPT(8)
```